An operations lawyer at a wholesale garden supplier keeps a spreadsheet of the AI tools running across the business, but she has lost track of which ones were ever formally reviewed. She needs a to-do list.

Sharing the spreadsheet during setup of the ai-governance-legal plugin, from Anthropic's claude-for-legal repository, produces one. The plugin's cold-start-interview skill accepts a model inventory or AI system register as a seed document, and even a spreadsheet listing what AI is running and where counts. Claude is told to note every AI system in production from that inventory, then cross-reference each one against whether an impact assessment was done for it. The skill states the result in one line: "Gaps are the backlog." Systems in production with no impact assessment are the ones still waiting for that work.